**Got three bash `tool_use` blocks in one Claude response. Run them concurrently in separate shells? One reply each?**

Neither. Claude can return several `tool_use` blocks, each naming a command, in a single response when it uses the Claude API bash tool. Run those commands in the order they appear, all in the same bash session. Because that session keeps its working directory, environment variables, and created files, a later command sees what an earlier one did. Once all three have run, collect their `tool_result` blocks and return every one of them together in a single `user` message instead of sending three separate replies.